**Some keys on our parent API keys page have a warning icon. Are they broken?**

No, they keep working. In the centralized management console at admin.claude.com (beta, Enterprise plans), the Organization column tells you where a key came from. A key created in the parent console shows the parent organization's name. A key that was created from a child organization but works across every organization shows that child's name with a warning icon.

Both kinds are managed in the parent console. Open a key's actions menu to disable, re-enable, or delete it. If you disable a key that works across every organization, child organization admins can't turn it back on.